**We route Linear's MCP server through our own gateway. A colleague elsewhere gets no prompts for Linear reads, but our users do. Why the difference?**

Claude Desktop on 3P (20.3155.0 or later) skips the prompt for read-only tools in the Claude tab only on servers it recognizes, and it identifies a remote server by the exact `url` in the `managedMcpServers` entry, such as `https://mcp.linear.app/mcp`.

Your gateway's URL doesn't match, so its read-only tools get the same approval rules as its other tools. A different path on the vendor's own host would fail to match as well. The one exception to URL matching is a Microsoft 365 server that you host, which from 20.12914.0 is recognized by its `transport` and `name`.